**Can I slip a note like "please keep it brief" next to the result I return for a tool that Claude called from code execution?**

No. With programmatic tool calling on the Claude API, where Claude's code calls your tools from inside a code execution container, the user message that answers pending programmatic calls is restricted to `tool_result` blocks. A `text` block, or any other kind of block, doesn't belong in that message. A valid reply looks like this, with the `tool_use_id` taken from the call you're answering:

```json
{
  "role": "user",
  "content": [
    {
      "type": "tool_result",
      "tool_use_id": "toolu_def456",
      "content": "[{\"customer_id\": \"C1\", \"revenue\": 45000}]"
    }
  ]
}
```